Priya edits a regional travel magazine and needs a cover photo that was made by a photographer rather than generated by software. She already drafts her layouts with Claude and would like to handle the picture hunt in the same place.

The Claude marketplace on claude.com lists Getty Images under the tagline "Search, license, and use premium visuals with ease." According to that listing, the Getty Images MCP server helps users find a creative or editorial image or video for a project, confirm usage rights, and license premium, non-AI generated, production-ready visual content, all directly from a Claude conversation. For Priya, finding the picture, checking whether she may use it, and licensing it can happen in one chat. She adds it from the listing's "Add to Claude" button, and she needs an existing Premium Access subscription or Editorial Subscription permission with Getty Images.